**Tool reference: the Pursuit plugin for Claude**

Pursuit appears among the plugins in the Claude marketplace on claude.com. It is meant for sellers and go-to-market teams whose customers are in the public sector, and its tagline reads "Find & Win Public Sector Opportunities Early". The marketplace listing names 24 tools, which are sorted below into groups according to their names.

**Search and query (five tools).** Four names begin with "search": `search-entities`, `search-contacts`, `search-documents` and `search-api`. The fifth tool in this group is `query-graphql`.

**Retrieval (three tools).** Each of these begins with "get": `get-document`, `get-entity-research` and `get-radar-profile`.

**Research, signals and actions (seven tools).** Three names refer to research, namely `run-research`, `research-column` and `list-entity-research`. The other four are `preview-signals`, `run-play`, `radar-action` and `create-worksheet`.

**Products (three tools).** The product tools are `create-product`, `list-products` and `update-product`.

**Filters (five tools).** Persona filters and authority-level filters each have a list tool and a manage tool: `list-persona-filter` pairs with `manage-persona-filter`, and `list-authority-level-filter` pairs with `manage-authority-level-filter`. The group also contains `list-filter-options`.

**Users (one tool).** The only tool in this group is `invite-user`.

Together the six groups account for the whole list, since five, three, seven, three, five and one add up to 24.